A contractor joined a museum-ticket kiosk project on Monday and can't open the Claude Console from her studio. She has no VPN login, and the office is in another city. She messages the team channel asking who can let her in.

The organization uses IP allowlisting, a beta setting that accepts covered traffic only from listed IP ranges, and her studio's address isn't among them. Any admin or owner who is connected from a listed network can add that address for her. The edit has to be saved and confirmed, and changes can take up to 15 minutes to apply.

Whom to ask depends on the organization type. Had this been a Claude Enterprise organization, messaging an admin wouldn't help, because admins there can't change the list. She would need an owner or primary owner.